**Decision guide: `/ship` or repository-wide Claude Ship?**

Anthropic's Claude Ship, which reviews and fixes pull requests and makes approval decisions under a team's policy, offers two starting points.

**First, can your organization use it?** Availability covers Claude Team and Enterprise plans, for repositories hosted on GitHub. It excludes organizations that have Zero Data Retention, the HIPAA configuration, or customer-managed encryption keys.

**Choose `/ship` to try it on your own pull requests.** When a change is ready, run this in Claude Code:

```
/ship
```

Claude pushes the change, opens the pull request, reviews it, and works on feedback and failing checks to help get it ready to merge. Your permissions and the repository's branch rules determine what can merge. The command started rolling out in Claude Code and the desktop app on November 23, 2026, and running it counts as regular Claude Code usage.

**Choose the repository route to cover a whole team.** With Claude Ship on for an entire repository, it acts on the team's pull requests automatically and nobody needs to invoke `/ship`. An admin switches on Code Review (the reviewer) and PR Steward (the agent that works on fixes) per repository. Claude Approvals, which applies the approval policy, begins once a connected repository has a policy file on its default branch, and an admin is able to turn it off.

**Weigh the cost.** Claude Ship usage is billed on tokens. The bill varies with how many pull requests are covered and how large they are, the review level, the frequency of reviews, and the amount of work PR Steward performs. Spend limits are available to admins for Code Review and PR Steward.